Omar, a sales operations analyst, has a Markdown file of lead-qualification steps called `steps.md`. He wants the company's Model Context Protocol (MCP) server to offer it to agents and asks whether it can go up as it is.

It needs reshaping first. The MCP Skills Extension proposal (SEP-2640, created 2026-04-23) says that a skill served over MCP MUST conform to the Agent Skills specification. A skill is a directory, and that directory MUST have a `SKILL.md` at its root. The file MUST open with YAML frontmatter holding at least `name` and `description`, and the `name` value is the skill's name. Omar creates a `qualify-leads` directory and begins its `SKILL.md` like this:

```yaml
---
name: qualify-leads
description: Steps for qualifying inbound sales leads.
---
```

His steps follow below the frontmatter.